When each person in a group needs to choose their own size of a shirt or hoodie, a shared group-buy link lets everyone make that pick themselves. The group-buy link is one of three finishing routes; the other two are publishing a small storefront and ordering directly for oneself or the team. All three come from Merch Maker, a plugin on the Claude marketplace that designs custom merch with the user in the chat.